A team is moving its meeting-summary tool from the Claude API to Claude in Microsoft Foundry. Its current requests set `inference_geo: "us"`, which keeps inference in the United States, and the lead wants matching behavior on Azure along with a budget that reflects it.

In Claude in Microsoft Foundry, the match is a deployment type. Deployments hosted on Azure can use US Data Zone Standard, which keeps inference within the United States and is equivalent to `inference_geo: "us"` on the Claude API.

The price effect is identical as well: a 1.1x multiplier applies to deployments of that type. Foundry rates token usage in USD and bills it through the Azure Marketplace in Claude Consumption Units (CCUs) at $0.01 each. Before any negotiated discount, usage worth $100 at standard rates comes to $110, or 11,000 CCUs, on a US Data Zone Standard deployment.